A senior advisor reads a trainee's draft pitch for a young couple saving for their children's college. It could have been addressed to anyone, it dwells on high returns, and it has no fine print.

Three notes in the investment-proposal skill from anthropics/financial-services (meeting-prep-agent plugin) address those faults. The first says the proposal "should feel personalized, not templated", which means referencing the prospect's specific situation, here the college goal. The second says "Don't oversell performance" and directs the writer to set realistic expectations and emphasize process. The third says to always include disclaimers, giving as examples that projections are hypothetical and the disclaimer about past performance. The advisor can return the draft with three matching requests: mention the couple's circumstances, tone down the return claims in favor of process, and add the disclaimers.